**Admin briefing: Claude Code and Claude Desktop controls shipped December 14–18, 2026**

Four updates this week are for administrators. Two concern sign-in, one concerns cloud environments and one concerns plugins.

**Company sign-in.** An organization that routes Claude Code through its own LLM gateway can set up company sign-in using device management. Its people authenticate through the organization's identity provider, with no `apiKeyHelper` script.

**Browser fallback for Microsoft Entra ID.** This option is for Claude Desktop on third-party (3P), the arrangement in which Claude runs through a provider that the organization chooses, like Amazon Bedrock. It covers people who sign in with Microsoft Entra ID through their operating system's account broker, either to the organization's LLM gateway or to its proxy for Amazon Bedrock. Admins can have that sign-in continue in the browser when the broker is missing or fails.

**Shared cloud environments.** Owners on Team and Enterprise plans can switch off personal cloud environments in Claude Code on the web. Once they do, members are able to start new sessions only in environments that are shared with the organization.

**Plugin redirection.** Claude Code has a managed setting called `pluginRedirects`. Admins use it to shift people from a plugin to a vetted copy held in a marketplace the organization manages. The plugin's enabled state and its non-secret options are kept through the move.